# How recent is a Claude model's knowledge? Opus 5.5 and the current lineup

Each Claude model has a reliable knowledge cutoff, defined as the date through which its knowledge is most extensive and reliable. A second date, the training data cutoff, is listed separately. For Claude Opus 5.5, a legacy model, the two coincide: both are June 2026.

Within the current lineup the reliable cutoffs fall into two groups, and they do not follow price. Claude Opus 5.6 and Claude Sonnet 5.6 reach October 2026. Claude Fable 5.2 and Claude Haiku 5.5 stop at June 2026, the same month as Claude Opus 5.5. Claude Fable 5.2 has the highest base price of the four, at $8 for input and $40 for output per million tokens, yet Claude Sonnet 5.6 at $2 and $10 has the later cutoff. Claude Opus 5.6 sits between them at $4 and $20, and Claude Haiku 5.5 starts from $0.10 and $0.50.

For a team on Claude Opus 5.5 that wants newer knowledge, the direct route is Claude Opus 5.6. It is the current Opus model and the suggested migration target, and it gains four months of reliable knowledge while the base input and output prices stay the same.

Recent material can also travel in the request. Claude Opus 5.5 reads both text and images, so an August 2026 changelog can be pasted in as text or supplied as a screenshot. The reply is text in either case. Room for such material is the same throughout this group, because Claude Opus 5.5 and all four current models have a 1M-token context window and a 128K-token maximum output.